The classic Zoom OAuth scope `phone:master` extends to SMS and fax in sub accounts' Zoom Phone information. On the SMS side, its associated APIs include Post SMS message, Get SMS by message ID, Get account's SMS sessions, List SMS campaigns and Assign a phone number to SMS campaign. On the fax side, they include Download fax file, Get account's fax logs and Get extension's fax logs. These entries come from the Zoom plugin's `classic-scopes.md` file in Anthropic's knowledge-work-plugins repository.